# Rollout plan: vision tooling for Claude Fable 5.1 in two phases

This plan covers a product that asks Claude Fable 5.1 about dense charts today and will accept video later.

| | Phase 1 | Phase 2 |
|---|---|---|
| What the model gets | An image-cropping tool only | Agent access to a container |
| Overhead | Lower | Running a container |
| Benefit | Helps | Full benefit |

## Phase 1: crop tool

The team cannot yet take on the overhead of a container, and that is the situation in which a standalone crop tool is the right choice. The tool returns whichever region of the image the model selects, cropped and enlarged. Claude Fable 5.1 can then inspect specifics, such as a footnote or a cluster of data points, in more depth. The tool also scales test-time compute (computation used while answering) with image tokens. Implementation starts from the crop tool recipe, which contains a working definition: https://platform.claude.com/cookbook/multimodal-crop-tool.

## Phase 2: agent with a container

Phase 1 is an improvement but not the complete setup. To get everything Claude Fable 5.1 offers on complex visual inputs, the model runs as an agent with access to a container. The work items are:

- Store the raw chart images in the container.
- Store raw videos there too when video support ships, since the container serves video input as well as stills.
- Install basic image-processing libraries, for example PIL and OpenCV.